**Q: How do I kick off the Feature Dev plugin? Do I have to describe the feature up front?**

You can start the Feature Dev plugin from the Claude marketplace either way. The first option is to run `/feature-dev` followed by a description of what you want to build:

```
/feature-dev Add user authentication with OAuth
```

The second is to run the command by itself, which starts the guided workflow:

```
/feature-dev
```

From there the plugin walks you through its seven phases: discovery, codebase exploration, clarifying questions, architecture design, implementation, quality review and a final summary.